Halfway through a long bookkeeping session, Olu's agent was given an extra invoice-export function. After the earlier turns were summarized, the function was no longer in effect, although his code's check for an empty list of changes never fired.

Olu uses the compact-2026-09-04 beta of the Claude API's Messages API (`POST /v1/messages`), where a `compaction` block summarizes messages and may report tool additions and removals in `tool_changes`. That field is absent, never `[]`, when the summarized messages held no tool block or the server did not record the changes. The request's `tools` then apply after the summary. A caller that still needs the changes sends them itself, in a `role: "system"` message placed after the compaction block.

In plain Python, the correct test looks for a missing key:

```python
if "tool_changes" not in block:
    resend_changes = True  # send them in a role: "system" message after the block
```